The GetWhys plugin for Claude, which grounds marketing, sales, and go-to-market work in what real buyers said, ships with two components. One is a connector named Getwhys, which connects to `api.getwhys.io`. The other is a skill named `validate-gtm-output`, where "gtm" stands for go-to-market. Both appear under "What's included" on the plugin's page in the Claude marketplace on claude.com.